Ending Claude's output at a string the app chooses is not an option when a Swift app calls Claude by way of Apple's Foundation Models framework. The Messages API feature for this is stop sequences, and Apple's provider protocol offers no way to represent it. Claude for Foundation Models, the beta package that supplies this connection, therefore lists stop sequences among its unavailable features. It is a provider for Apple's framework and not a general-purpose Messages API client.